**Is the Military and Veteran Family Assistant an official VA service? I figured I'd have to log in with my military credentials and maybe pay something before it could file a request for me.**

None of that applies. The Military and Veteran Family Assistant, a connector in the Claude marketplace, is not the VA or the military. It is free, and it needs no sign-in, so there are no credentials to enter for it. Its role is also narrower than filing requests, because it only looks things up. What you get is Claude working from a reviewed list of programs for military and veteran families, with pointers on where to start and how to reach each program.